Why would a team rewrite Bun in Rust, and how did it go about the work? Both questions were the subject of a session at Code w/ Claude 2026 Tokyo. The team behind the rewrite used dynamic workflows in Claude Code, and the person who walked through the reasons and the process was Jarred Sumner, Bun's creator.